**Worked example: tallying flagged comments with Claude (Python SDK)**

A forum team moderates comments with the Claude API and wants to know which policy categories are triggered. They start from the 12 unsafe categories defined in Anthropic's example prompt: Violent Crimes, Non-Violent Crimes, Sex Crimes, Sexual Content, Child Exploitation, Self-Harm, Hate, Conspiracy Theories, Indiscriminate Weapons, Intellectual Property, Privacy and Specialized Advice.

For each comment they build an `assessment_prompt` string that contains the comment and the category definitions and asks for only a JSON object with `violation`, `categories` and `explanation`. The function below sends it using the SDK's `client` object and counts the results.

```python
import json

counts = {}

def moderate(assessment_prompt):
    response = client.messages.create(
        model="claude-haiku-4-5-20251001",
        max_tokens=200,
        messages=[{"role": "user", "content": assessment_prompt}],
    )
    text_block = next(block for block in response.content if block.type == "text")
    assessment = json.loads(text_block.text)

    violation = assessment["violation"]
    categories = assessment.get("categories", []) if violation else []
    explanation = assessment.get("explanation") if violation else None

    for category in categories:
        counts[category] = counts.get(category, 0) + 1
    return violation, categories, explanation
```

The request uses the Haiku model for its lower cost, a single user message, and a 200-token output limit. The reply's first text block is decoded as JSON. If `violation` is false, the function returns an empty list and `None`, so nothing is counted. If it is true, the listed categories are added to `counts`.

The tally supports a production best practice: keeping track of the types of content flagged, in order to spot trends and find areas to improve.